**Calling the Admin API from Rust**

A Rust program that scripts customer-owned storage setup for Enterprise Frontier Safeguards (beta) has one preparation step for its dependency: the Anthropic SDK's Admin API methods must be switched on first. Customer-owned storage keeps a workspace's Sealed Safety Data in a bucket in your own cloud account. The command below adds the `anthropic` crate with the feature named `admin`.

```bash
cargo add anthropic --features admin
```